Email Campaigns - Automations.app is a plugin listed on the Claude marketplace, at claude.com/marketplace/plugins/email-campaigns-automations-app. Its listing describes it as "14 practical AI agent skills" for email campaign setup and for managing email campaigns in Poptin. The plugin is instruction-only: what it adds to Claude is the set of skills, and it does not include the link to Poptin. A user has to connect Poptin separately.